Publishing to Instagram professional accounts, to Facebook Pages that the user manages, or to LinkedIn personal profiles (limited) is covered by one Claude marketplace plugin, according to its listing. The same plugin is listed as working with Bluesky, Discord, Mastodon, Pinterest, Telegram, Threads, X and YouTube. TikTok is not among the working platforms, since its status is given as "in review". That plugin is A1 Lane.